**Is `size_bytes` the length of the extracted text? The numbers don't line up.**

*I compared it with the `text` field on an attachment in our Inference hooks logs.*

They measure different things. In an `attachment` block sent to your AI security server, `size_bytes` is the size of the original file, and `file_name` is the original file name or path. The `text` field holds the attachment's text content when there is any, such as extracted document text, an audio transcript, or link metadata.

Each of these can be `null` when the value isn't known. An image, for instance, arrives with both `file_name` and `text` set to `null`, so check for null before comparing anything. Inference hooks are offered only to Claude Enterprise organizations.